**Filling in a sidebar row for a past agent conversation**

A row in a conversation history sidebar needs a label, a time, and perhaps a branch or a tag. In the Python Claude Agent SDK (v0.1.51 onward), all of that comes from the `SDKSessionInfo` objects returned by `list_sessions()`, through `session_id`, `summary`, `custom_title`, `last_modified`, `git_branch` and `tag`. Two details need handling. The timestamp counts milliseconds rather than seconds, and a session may have no branch, tag or custom title.

```python
from datetime import datetime
from claude_agent_sdk import list_sessions

rows = []
for s in list_sessions(directory="/path/to/project"):
    rows.append({
        "id": s.session_id[:8],
        "title": s.custom_title or s.summary,
        "modified": datetime.fromtimestamp(s.last_modified / 1000).strftime("%H:%M:%S"),
        "branch": s.git_branch or "-",
        "tag": s.tag or "-",
    })
```